**Q: After `list_tools()` on my Model Context Protocol (MCP) session, I assume I hand-write Claude tool definitions and a loop that forwards each call to the server. Is that really the job in Python?**

No, the Anthropic Python SDK covers both parts. The helper `async_mcp_tool(tool, mcp_client)` in `anthropic.lib.tools.mcp` turns one MCP tool into a Claude API tool. Give the converted list to the SDK's tool runner, `client.beta.messages.tool_runner()`, and the runner executes the tools automatically.

```python
from anthropic.lib.tools.mcp import async_mcp_tool

tools_result = await mcp_client.list_tools()
tools = [async_mcp_tool(tool, mcp_client) for tool in tools_result.tools]
```

Here `mcp_client` is your initialized MCP session. This route is meant for connections that you manage yourself, such as a local stdio server. The helpers install with `pip install "anthropic[mcp]"`, which needs Python 3.10 or later.